**What did the call return? Results, raw responses and pages in the Claude API PHP SDK**

Methods of the PHP SDK hand back different kinds of object, and each kind is read in its own way.

| Call | Return value | How to get the data |
|---|---|---|
| `$client->messages->raw->create([...])` | the HTTP response | `getHeaderLine()` for a header, `parse()` for the normal result |
| `$client->beta->messages->raw` methods | the HTTP response | the same; `'betas'` is one of the input keys |
| `$client->models->list()` | a page | `pagingEachItem()` or `getItems()` |

**Raw responses.** The `->raw` property is the route to HTTP details; a method called `withRawResponse()` doesn't exist in PHP. Input changes shape under `->raw`: named arguments aren't accepted, and everything goes into one array with the usual camelCase keys.

```php
$response = $client->messages->raw->create([
    'model' => 'claude-opus-5-6',
    'maxTokens' => 1024,
    'messages' => [['role' => 'user', 'content' => 'Hello']],
]);

$left = $response->getHeaderLine('anthropic-ratelimit-requests-remaining');
$reset = $response->getHeaderLine('anthropic-ratelimit-tokens-reset');
$message = $response->parse();
```

No second request is needed, since both headers and the message come from the same `$response`.

**Pages.** A page is one portion of a longer listing. Putting it straight into `foreach` is a mistake when items are wanted, because each loop value is then a page. `pagingEachItem()` fetches every item in the listing, while `getItems()` stops at the items of the current page.

```php
foreach ($client->models->list()->pagingEachItem() as $model) {
    echo $model->id, "\n";
}
```